**"Lost contact with your folder"**

"Lost contact with your folder" is shown by a Claude Code project thread running on your computer when the Claude Code session there stopped responding. Usually the computer slept, or the desktop app or `claude remote-control` quit. Wake the computer, then restart whichever is no longer running. For the desktop app, reopen it and confirm the Remote Control dropdown still reads **Continue and start new sessions** or **Only start new sessions**. In a terminal, run this again in the same folder:

```
claude remote-control
```

Projects are in public beta on Pro, Max, Ultra, Team, and Enterprise plans.